A freelance web developer is tired of switching between her code editor and a separate chat window. She wants one workspace where an assistant helps her write code alongside her, and she wonders which model sits underneath such tools.

Windsurf is one answer. Anthropic's customer case study on the company calls Windsurf a leading AI coding platform and explains that it uses Claude to power two things. The first is its AI-native IDE, short for Integrated Development Environment, the program in which a developer writes code. The second is Cascade, an AI agent that the case study describes as an intelligent coding partner meant to help developers write better code faster. Windsurf's product combines the two, so the modern editor and the Cascade agent come together, with Claude behind both.